Before his logistics company adds any tool to its software catalogue, Kwame writes a short summary of what the vendor says about itself. Today's entry is a web data connector that an engineering team wants to try with Claude, and he is noting what it states about standards and scale. The connector is Nimble, and its Claude marketplace listing ends its description with one sentence on both subjects: "SOC 2 compliant and built for production scale." Kwame can record two statements from that line. The first is that Nimble is compliant with SOC 2, and the second is that it is built for production scale. Both are Nimble's listing describing Nimble, so his summary attributes them to the listing.